**Outtake's Claude webinar: what topics?**

Three topics are listed for "Long Running Agents: How Outtake built a cyber investigator on Claude," an on-demand webinar on claude.com. The first is how Outtake, which built a fleet of cyber agents to fight online threat networks, uses Claude to autonomously investigate and map threat infrastructure at scale. Second come practical patterns for building long-running agents that handle complex, multi-step workflows. The last topic is the lessons learned from shipping agentic security workflows in production. Speakers from Outtake and Anthropic are featured, and the webinar includes a live demo of Outtake's Recon Agent, which is built on Claude.